**The Files API as the download path for Agent Skills output**

The Files API is how an application downloads a file that an Agent Skill created during a Claude Messages API request. The Skill's output, such as a PowerPoint presentation, is saved as a file in the code execution container, the environment where the Skill's code ran. The Messages API response points to it with a file reference that includes a file ID. Retrieval takes two steps: extract that ID from the response, then pass it to the Files API to download the file.